**Q: I'm fairly new to this and I'm building a little logging dashboard for my app, which lets Claude search the web. When a search fails, what does the API hand back, and which values should I expect?**

On the beta Claude Messages API (`POST /v1/messages`), look inside the `web_search_tool_result` block in the response's `content` array. For a failed search, that block's own `content` field is a `web_search_tool_result_error` object in place of the array of results. The object's `error_code` takes one of six values: `invalid_tool_input`, `unavailable`, `max_uses_exceeded`, `too_many_requests`, `query_too_long` or `request_too_large`. For example:

```json
{"type": "web_search_tool_result_error", "error_code": "query_too_long"}
```

Your dashboard can group failures by those six strings.